To read activity events from across an organization, an integration queries the Activity Feed of Anthropic's Compliance API at `GET /v1/compliance/activities`. Any key can do so if it carries the scope `read:compliance_activities`. For a Compliance Access Key, the **Scopes** column in the **Keys** section of claude.ai's API settings page shows whether the key holds it.